Writing an outage runbook for a courier startup, a developer reaches the step "get Claude request checks running again" and wonders whether the service must approve Anthropic's probe. Its strict rules would probably refuse it.

The service is an AI security server for Inference hooks, available only to Claude Enterprise organizations. After sustained webhook failures trip the circuit breaker, Anthropic sends recovery checks using a synthetic test prompt. The runbook needs four facts:

- Any valid verdict, deny as well as allow, resets the breaker and enforcement resumes.
- A webhook failure on a check leaves the breaker tripped, and the checks continue.
- An Owner can turn **Enforce verdicts** back on at any time.
- Configuration changes by an Owner stop the automatic checks.

No special approval rule is needed. The runbook should warn that automatic recovery can't be counted on after an Owner edits the configuration.